Over a weekend, Oskar made his Claude agent noticeably quicker by changing several settings at once. On Monday a colleague noticed that some answers had become wrong, and nobody could say which change caused it.

The Claude Cookbook notebook "Latency Optimization on the Claude API" orders its work to prevent this. It observes that a fast agent is relatively easy to make, while a fast agent that maintains the desired behavior is harder. So before tuning any lever, the notebook builds an eval that does two jobs: it measures latency, and it establishes a quality bar to hillclimb against, meaning to improve against step by step. With that eval in place, Oskar could test each setting and keep only the speedups whose results still clear the bar.